**Q: I'm counting the entries in `agent_ids` to work out how many channels a role got, and it never goes past 100. Is that a bug?**

It's the designed behavior. In the Compliance API activity feed (GET `/v1/compliance/activities`), the `ccr_role_channel_assignment_updated` activity records an org owner or admin setting the Slack channels that an RBAC role's holders may configure for Claude in Slack. Its optional `agent_ids` array lists the channel-silo agents, with IDs beginning `cagt_`, that are assigned after the write. That array is capped at 100 entries.

For the true total, read `channel_count`, which is the uncapped number of channels assigned after the write. An event with `channel_count` of 140 will therefore show at most 100 IDs in `agent_ids`, so the array's length is not a reliable count.